Marisol sells hand-dyed scarves on Etsy from her home studio, and she cannot tell whether a sale leaves her with enough money once the platform has taken its share. She also suspects that the fees depend on the country she sells from.

Product Pricing for Etsy, a plugin listed in the Claude marketplace, is built for this question. According to its listing, it shows an Etsy seller three things: every Etsy fee for the seller's country, what is left for the seller after those fees, and the price needed for the profit the seller wants. For Marisol, that covers both what a scarf earns today and what she would have to charge to earn more.

She gets it from the plugin's page in the Claude marketplace, where the "Add to Claude" link opens in a new tab.